**Q: My understanding is that Claude can pick the relevant skill on its own, without me naming it each time. Correct?**

Correct, on one condition. According to Anthropic's article "Improving frontend design through Skills" (November 12, 2025), Claude can autonomously identify and load relevant skills based on the task at hand when it has been equipped with the skills and with the necessary tools to read them. Skills are documents of instructions and domain knowledge stored in a designated directory, so the file-reading tools are what give Claude access. Anthropic's example is a request to build a landing page or create a React component: Claude can load a frontend design skill at that moment and apply its instructions just-in-time.